**Sharing one file among plugins in a marketplace**

Two Claude Code plugins in the same marketplace can use a common file without either one declaring an outside path. A declaration like `./../shared.md` fails: Claude Code reports "path escapes plugin directory", drops the path, and loads the remainder of the plugin. What works is a link placed within the plugin's own directory that points to the shared file. That link must be a symlink of the kind permitted by the marketplace symlink rules.